**Our team ruled out Claude's code execution tool in mid-2025 since nobody here writes Python. Is that reasoning still sound?**

It described the first version accurately, but it went out of date on September 2, 2025. The original code execution tool was Python-only. On that date Anthropic launched v2 of the code execution tool in beta, and its capabilities grew to include writing code in other languages. The v2 release replaced the original tool with Bash command execution and direct file manipulation. A decision made in mid-2025 would have been based on the Python-only tool, so it predates the version that removed the limitation your team objected to.